**Q: How do I turn on the built-in Excel skill in a Messages call?**

In the Claude Skills Cookbook's Excel example, two arguments to `client.messages.create` do the work. The `container` argument lists the skill, with type `anthropic`, skill ID `xlsx` and version `latest`. The `tools` argument adds the code execution tool, since Skills create files during code execution. The example uses `claude-sonnet-5-5` and a `max_tokens` of 4096:

```python
from anthropic import Anthropic

client = Anthropic(api_key="your-api-key")

response = client.messages.create(
    model="claude-sonnet-5-5",
    max_tokens=4096,
    container={
        "skills": [
            {"type": "anthropic", "skill_id": "xlsx", "version": "latest"}
        ]
    },
    tools=[{"type": "code_execution_20250825", "name": "code_execution"}],
    messages=[{
        "role": "user",
        "content": "Create an Excel file with a simple budget spreadsheet"
    }]
)
```

The cookbook also says that Skills require specific beta headers, which its notebooks set automatically.